Recomputing collection routes takes a waste-hauling company's optimizer a long while, and looking up a truck's capacity takes an instant. When `claude-opus-5-6` requests both in one Claude API turn, the dispatcher's assistant holds back the quick answer until the slow job ends, because all results belong in one message.

Async tools, an optional feature for slow custom tools, fits this case. Under parallel tool use, every `tool_use` block gets a `tool_result` block in the next user message, matched by `tool_use_id`. With async tools, the optimizer call's `tool_result` block in that message can have `status: "running"`, alongside the finished capacity result. The application sends the optimizer's output in later messages.

The usual formatting still applies to that first reply: one `tool_result` per call, in a single user message, placed before any text content.